**Don't send a "settings changed" alert on a timestamp alone**

An alert that fires whenever a Slack channel's last-changed time advances in the Claude Tag API can produce false positives, because that time may move for changes that no response displays. It does move for real setting edits made in Slack, in claude.ai or through the API. Re-read the channel before alerting. The field is `updated_at` (C#, Go: `UpdatedAt`; Java, PHP: `updatedAt`), and the API is in beta for Claude Enterprise organizations only.